The Remesh connector is listed in the Claude marketplace and, according to its listing, securely links a user's Remesh workspace to Claude. Remesh is a platform for research conversations with real participants. Once the link is in place, the user can work across the full research loop: designing studies, recruiting audiences, launching conversations and exploring the results, all without leaving their workflow.